Each month a finance analyst at a software consultancy compares the spending figures that developers see in Claude Code with what the company really pays. The numbers differ, because her company negotiated its own rates and the tool's figures are based on list price.

The fix is `modelPricing`, a managed setting in Claude Code. It makes three things use the organization's contracted rates instead of list price: the `/cost` command, the status line, and telemetry. She asks the company's administrator to set `modelPricing`. After that, a developer who runs `/cost` or glances at the status line sees figures based on the prices the organization pays, and Claude Code's telemetry uses those same contracted rates.